How does a technology company get about a hundred contractors, manufacturers and logistics owners into one room on a workshop day? An events planner at a nonprofit asks this while trying to fill her own training session.

On the Claude SMB Tour, Anthropic's free half-day AI workshops for small business owners, local partners filled the seats. Lina Ochman, Anthropic's Head of U.S. SMB, wrote in September 2026 that every room on the tour was filled by a local partner. Chambers of commerce, regional AI hubs and economic development organizations invited their own members. Each stop drew roughly 100 business owners, and more than 1,000 owners and operators attended across ten cities, among them Chicago, Tulsa, Baton Rouge and Salt Lake City. The planner's equivalent move is to approach those same kinds of organizations in her area.